Lucía maintains a Model Context Protocol (MCP) server that renders floor plans for architects. A client has asked to hear only about fairly serious events during a render, and she must decide which messages to send, where, and when.

MCP Logging in protocol version `2026-07-28` answers all three. When a request's `_meta` metadata contains `io.modelcontextprotocol/logLevel`, the server MAY send `notifications/message` notifications at or above the requested level. They travel on the response stream of that request and come before the final response.

If the client sets `warning`, Lucía's server may send `warning`, `error`, `critical`, `alert` and `emergency` messages, leaving out `debug`, `info` and `notice`. Sending is optional, so a render with no log messages is still valid. Because Logging is deprecated as of `2026-07-28`, her existing server SHOULD migrate to `stderr` for stdio transports or to OpenTelemetry.